**Self-test: six statements about Claude thinking, true or false**

Thinking is the reasoning Claude does ahead of its answer, and Claude API responses carry it in thinking blocks. Judge each statement before reading the verdict.

**1. "A thinking block holds Claude's reasoning word for word."** False. A separate model reads Claude's full thinking and writes a summary of it, and that summary is the block's text. The key ideas survive in it.

**2. "One of the `display` values exposes the raw reasoning."** False. The `display` setting governs how much thinking text you see, and none of its values returns the raw thinking. A developer with the rare need for raw thinking has to write to Anthropic sales at sales@anthropic.com.

**3. "Showing less thinking lowers the bill."** False. The full thinking is charged whichever `display` value the request uses.

**4. "`adaptive` belongs to the list of effort levels."** False. `adaptive` names a thinking type. Effort levels, such as `high`, are values of a different control.

**5. "Thinking cannot supply a fact that Claude does not have."** True. Reasoning works with what Claude has, so it adds no missing facts, and some answers do not improve with it at all.

**6. "Thinking blocks must be stripped before a conversation moves to another model."** False. Blocks may travel to a different model or platform, and they should go unchanged. When the receiving model can't read a block, the API drops it and does not bill for it.